Running Claude autonomously normally calls for several components: a loop that drives the agent, a sandbox to work in, a layer that executes tools and a runtime to host it all. Teams that prefer not to write those components can get them already built, as a fully managed environment where reading files, executing commands, web browsing and running code all happen securely. The Anthropic product that delivers this harness and infrastructure is Claude Managed Agents, which is in beta.